**Zacks Data in the Claude marketplace**

Zacks Data is a plugin that brings financial data from Zacks Investment Research into an AI chat. Its listing in the Claude marketplace, at claude.com/marketplace/plugins/zacks-data, carries the tagline "Trusted Financial Data from Zacks Investment Research." The word "trusted" is the listing's own description of the data.

Three names appear on the listing, and each refers to something different. Zacks Investment Research is the origin of the data. Zacks Data is the title under which the plugin is listed. Zacks Connect AI is the server that the listing describes, and it is a Model Context Protocol (MCP) server.

According to the listing, Zacks Connect AI supplies four kinds of content: the Zacks Rank, estimates, fundamentals and market news. It plugs them into Claude, and also into ChatGPT, Cursor and other agents that are compatible with MCP. The server is therefore presented as working with several assistants rather than with Claude alone.

The listing also names the plugin's tools, of which there are four:

- `get_balance_sheet`
- `get_cash_flow`
- `get_company_snapshot`
- `get_income_statement`

All four names begin with `get_`. Three of them are named after financial statements, namely the balance sheet, the cash flow and the income statement. The remaining one, `get_company_snapshot`, is named after a company snapshot.